**`--append-subagent-system-prompt-file` in Claude Code**

The `--append-subagent-system-prompt-file` flag loads text from a file and appends it to the system prompts of subagents. It is the alternative to `--append-subagent-system-prompt` for text that is too long to pass on the command line.

```bash
claude -p --append-subagent-system-prompt-file ./subagent-rules.txt "query"
```

The flag applies only in non-interactive mode with `-p`. Claude Code doesn't allow it to be combined with `--append-subagent-system-prompt`, so a command uses either the file form or the inline form.